In the first week of triage in #data-requests, Claude sent two dashboard questions to the wrong analyst. Mei, who leads analytics, wonders where its answers come from and whether she will be rerouting the same mistakes forever.

Claude Tag's triage answers draw on what the Slack channel has already settled. That means two things: the channel memory, where saved guidance such as the triage role is kept, and the channel's own past threads. Routing gets more accurate as corrections land in channel memory.

So Mei should get her correction into memory instead of silently forwarding the request. The phrase "remember for this channel" saves to channel memory:

```text
@Claude remember for this channel: dashboard questions go to Luis, not to Hannah.
```

Saved that way, the correction applies to everyone's threads in the channel.